**Finalizing a file uploaded from Claude**

Finalizing is the last step of the second call in a file upload to a remote MCP server, under the experimental File Uploads and Downloads extension (`io.modelcontextprotocol/files`). The server copies the file it checked out of staging, runs the tool, and returns the tool's result to Claude. If it can't finalize the file, it returns a result with `isError: true` and doesn't run the tool. The staged bytes are kept until `requestState` expires.